**I decoded the Entra token from our AKS pod and `exp` minus `iat` comes out well over two hours. Could that explain why Anthropic rejects it?**

Yes, if the difference is above 7,500 seconds. With Entra Workload Identity on AKS, the Claude Console's **Connect workload** wizard creates the federation issuer with `max_jwt_lifetime_seconds` at `7500`, enough for the default 60- to 90-minute `client_credentials` token. A tenant token-lifetime policy or Continuous Access Evaluation (CAE) can lengthen the token beyond that, and Workload Identity Federation exchanges then fail with a `401` `authentication_error` until you raise the limit to match.

Edit the issuer on the **Issuers** tab of the Workload identity page. If the tenant also runs managed identity workloads, use `86400`, which covers both paths. A longer accepted lifetime keeps a leaked Entra token exchangeable for longer.